**Q: We've got a website plus a mobile app. What's the basic recipe for Claude login, and can the mobile app just poll our API until login finishes?**

Skip the polling. A desktop, mobile, or CLI app that waits for the sign-in's result must not fetch that result from your back end, by polling or similar means, because someone else could sign in as your user.

The recipe for signing in with Claude (beta) starts with a Claude sign-in button on your login page. On each click, your app sends the user to Claude, trades the code that comes back for an ID token, and then finds the user's account or creates it.